Access Transparency's triggers depend on where you use Claude, and each one is permanent and affects a single workspace. On Claude Platform or Claude Models on Google Cloud (Anthropic managed), there are three: turning on Enterprise Frontier Safeguards (EFS, beta), attaching a customer-managed key, or turning off Anthropic Human Review for the workspace. Claude Platform on AWS has two: turning on EFS or attaching a customer-managed key. If your company offers EFS to its customers, different rules apply only in the organization carrying that customer traffic. The feature records Anthropic personnel access to covered data.